Lena's internal assistant connects to a recipe server and to her company's wiki server. She gave the model one tool for fetching any document from any connection, then noticed that instructions from the recipe server could make the model pull wiki pages.

SEP-2640, the Model Context Protocol (MCP) Skills Extension (created 2026-04-23, Final), calls a model-callable read tool such as `read_resource` a cross-server confused-deputy vector when untrusted skill content drives it. A skill is a directory with a `SKILL.md` of workflow instructions.

Her application, the host, MUST bind such reads to the skill's originating server: a skill served by server A MUST NOT cause a `resources/read` against server B. Any cross-origin read MUST wait for explicit user approval, given per call and naming both servers. Lena MUST also identify servers by a label her host assigns, not by the `serverInfo.name` a server reports about itself.